**Before I let Claude write things about my users into memory files, what should I look at first?**

Start with data privacy regulations. Check GDPR and CCPA before persisting user data with the Claude API memory tool, and be cautious with personally identifiable information (PII). The tool saves files in a `/memories` directory that persist between sessions, and because it is client-side, the storage is controlled by your implementation.

Secrets fall under a stricter rule than PII. API keys, passwords, tokens and other secrets are never to be stored in memory files.

Look at access next. The reference implementations include no access control, so a multi-user system needs per-user memory directories and authentication in its tool handlers.